**Does the agent have to upload its own results?**

*I was about to give my Claude Managed Agents agent instructions for calling the Files API when it finishes a report. Is that needed?*

No upload step is needed on a cloud environment. Tell the agent to save the report in `/mnt/session/outputs/`. Files written there during the session are captured by the Files API automatically, and your code can list and download them afterwards.

Two conditions apply. First, the agent needs a way to create files, so the `write` tool (or `bash`) must be enabled. Second, the directory does not exist in a self-hosted sandbox, meaning an environment where tool execution runs in your own infrastructure. In that setup you choose an output directory and collect the files yourself.